In her garage, a homebrewer runs a Python script that asks Claude how to adjust hop additions for a bigger batch. It prints nothing until the entire reply is ready. She would prefer to watch a short account of the reasoning appear in the terminal, followed by the advice.

Streaming thinking summaries on the Claude API do this. The request to `client.messages.stream(...)` uses `model="claude-opus-5-6"` and `thinking={"type": "adaptive", "display": "summarized"}`. Inside `with client.messages.stream(...) as stream:`, this loop labels each block and prints both kinds of content:

```python
for event in stream:
    match event.type:
        case "content_block_start":
            print(f"\n[{event.content_block.type}]")
        case "content_block_delta":
            delta = event.delta
            match delta.type:
                case "thinking_delta":
                    print(delta.thinking, end="", flush=True)
                case "text_delta":
                    print(delta.text, end="", flush=True)
```

`thinking_delta` events carry the summary and `text_delta` events carry the answer. With Claude Opus 5.6 the summary prints after a pause, since it arrives when the reasoning is over. If Claude skips thinking, text comes first.